After porting a meeting-scheduling agent from Python to TypeScript, a developer notices that calendar failures no longer leave stack traces in the logs. Nothing is misconfigured. The SDKs differ here.

Both versions use the tool runner, the beta SDK helper that runs Claude's tool calls and turns thrown exceptions into tool results with `is_error: true`. The Python SDK writes the full exception, stack trace included, through the standard `logging` module each time a tool raises an unhandled exception. It is the only SDK that logs a failed tool.

In every other language, the tool function has to catch and log the exception itself before returning or rethrowing it:

```typescript
// inside the tool function; findSlots is the app's own code
try {
  return await findSlots(date);
} catch (err) {
  console.error(err);
  throw err;
}
```

Rethrowing lets the runner pass the error message on to Claude.